**Q: `name`, `type`, `description`, `mapping` in the TRES `exchangeRequiredFields` result. What's each one for?**

The `exchangeRequiredFields` query on the TRES MCP server returns the credential fields an exchange needs, and the `tres-wallets-upload` skill in the TRES Finance plugin for Claude Code gives each attribute its own role:

- `name` is the credential field key.
- `description` is the human-readable label to show the user.
- `mapping` is the key used when constructing `platformKeys`, for example `platform_keys.api_key`.
- `type` determines the input type.

`platformKeys` is the JSON string of credentials that the skill later sends with each exchange account in the `updateBatchInternalAccounts` mutation. A field whose `mapping` starts with `https://` is a guide link and is not collected as a credential.